The payload limit on Amazon Bedrock caps each request at 20 MB. It is a size limit, distinct from the token limit of a Claude model's context window. Requests to Claude on the `bedrock-runtime` endpoint that carry large documents or many images are the ones to watch, because they might reach 20 MB before they use up the available tokens.